Asking a grading model "which is better?" gives it nothing specific to check. An eval for a Claude API application should name checkable properties for the judge to assess. It should also handle the response under evaluation as untrusted data, so that text inside it is not followed as an instruction, and use structured output to make the parse deterministic. These three habits make up the LLM-judge check "concrete rubric, not vibes".